Under CMEK (customer-managed encryption keys), Claude Platform uses the customer's key for MCP and tool configuration and for what the Batch API and Skills API store at rest. Tool data at rest is covered for web search, web fetch, code execution, bash, text editor, structured outputs, computer use, and browser use. Three beta features are covered in the same way: MCP connector, advisor tool, and context management.